**Slow tool invoked from code that Claude wrote**

*We use programmatic tool calling, so Claude's code calls our `query_warehouse` tool. Some queries take minutes. Is a "running" reply OK there?*

No. On the Messages API, a call that Claude's code made through programmatic tool calling can't be an async call, even when the tool behind it is a custom tool. That means you can't answer it with a running result, the `tool_result` block with `status: "running"` that leaves a call open until a later result ends it. The restriction depends on where the call came from. Programmatic tool calling is also among the features that have limits when used together with async tools, so check those limits before one agent uses both. Async tools themselves need Claude Opus 4.8 or newer.